**The `claude_code.tool_result` event**

`claude_code.tool_result` is the OpenTelemetry event that Claude Code logs when a tool completes execution. It is exported through the logs/events protocol when `OTEL_LOGS_EXPORTER` is configured. Claude Code does not emit it for a tool call that was rejected. Rejections are covered by a different event, the tool decision event (`tool_decision`).